Asking a question across five city documents does not require calling any city's agent by hand. In the Claude Cookbook's multi-document agents example for LlamaIndex in Python (March 2, 2024, using `claude-opus-5-5`), one call on the top-level engine covers agent selection, tool use and answering. That call is `query_engine.query(...)`. To get the text of the finished answer afterward, the code accesses `response.response` on the returned object, as the notebook does when it displays each result.

```python
response = query_engine.query("Who and when was Houston founded?")
display(HTML(f'<p style="font-size:20px">{response.response}</p>'))
```